**The button label may vary**

An approved Claude Platform administrator at portal.anthropic.com should click whichever setup button appears after opening **Enterprise Frontier Safeguards** under **Programs**. It might read **Finish setup**, though that is only one example. Prompts follow about each organization's use and about whether it processes PHI, and they lead to the terms, where the administrator stops and chooses between accepting and finishing without them. Selecting **Customer use** or linking an organization along the way can't be reversed by the company. This is the Verification Portal's setup flow for Enterprise Frontier Safeguards (EFS), a beta program.